**Accounting for a round trip**

The team behind a live trivia-night host built on Claude tracks response times closely. They are about to protect stored data with their own key and want to know which operations to measure before and after.

The feature is customer-managed encryption keys (CMEK). Anthropic encrypts stored data with data keys, and the customer's key wraps (encrypts) and unwraps those data keys inside the customer's key management service (KMS). Each wrap or unwrap is a round trip to that KMS, which can add a little latency to reading and writing stored data.

The operations worth timing are therefore the ones that read or write stored data. Key location matters too: on Claude Platform and Claude Enterprise, Anthropic processes all encryption operations in US regions, so a key outside the US costs some latency.